**Choosing where a Claude Code mod's background text appears**

None of these options begins a turn. For persistent state, a line starting with `⚠` and the mod's name sits under the prompt until replaced: `$.ui.status(text)`. For a brief message, a toast with the mod's name lasts a few seconds, as a top-right box in fullscreen rendering or a right-hand line under the prompt in the classic renderer: `$.ui.toast(text)`. For a record Claude doesn't read, a dim line such as `my-mod: build finished` goes in the transcript: `$.ui.log(text)`. Inside the VS Code extension, the first two appear above the prompt box and the third in the conversation.